`aws_region` and `workspace_id` are options passed when creating `AnthropicAWS`, the beta Python client for Claude Platform on AWS. They override the `AWS_REGION` and `ANTHROPIC_AWS_WORKSPACE_ID` environment variables. Other SDKs spell them differently: `awsRegion` and `workspaceId` in TypeScript and PHP, `AWSRegion` and `WorkspaceID` in Go, `.region()` and `.workspaceId()` in Java, `AwsClientOptions.AwsRegion` and `AwsClientOptions.WorkspaceId` in C#, and `.region()` and `.workspace_id()` in Rust. A missing workspace ID makes the client fail with an error, and so does a missing region when one is needed.